A third-grade teacher has seen worksheets that use numbers her students won't meet for another two years, and she worries a generated check could do the same. The `k12-check-for-understanding` skill in Anthropic's k12-teacher-skills repository addresses this in one line of its cross-cutting checklist.

That line sets three conditions for each item Claude writes. The rigor label on the item has to match the standard. The item's format has to follow the skill's rigor table. The numbers and representations have to respect both the grade's range and the constraints of the confirmed learning component, which is the one idea within the standard that she approved before building began. The skill notes elsewhere that the standard decides number values, representations, and what is on-grade, which is why Claude asks for the grade when it can't be inferred.